Through Workload Identity Federation, a feature of the Claude Console, Anthropic comes to accept JWTs signed with your keys. Your organization uses it to register its identity provider, the service in your own infrastructure that signs short-lived JWTs for your back end. This matters in Claude Platform OAuth (beta) because the client assertion that authenticates your OAuth app is such a JWT, and `auth.claude.com` checks it against the keys registered for its issuer and against your app's settings.